**Q: What inputs does the admin Get Tunnel call take? I'm maintaining a wrapper around it.**

The Get Tunnel endpoint of Anthropic's Admin API, `GET /v1/organizations/tunnels/{tunnel_id}`, has a single path parameter: `tunnel_id`, a string holding the ID of the MCP tunnel you want.

It also defines two headers. `anthropic-version` is an optional string. `anthropic-beta` is an array of `AnthropicBeta` values, and existing integrations send `mcp-tunnels-2026-05-19` in it, together with the `org:manage_tunnels` scope.

Since you maintain a wrapper, note that the endpoint is deprecated and will be removed after a migration window. The wrapper will need to move to `/v1/tunnels` on the Claude API, with the `mcp-tunnels-2026-06-22` beta header and a WIF token carrying `workspace:manage_tunnels`.